**I have time to A/B test one thing in my lead-plus-workers setup: the lead model or the worker model. Which moves the score more?**

Test the worker. Anthropic's internal defect-search benchmark on Claude Managed Agents paired three orchestrators at `high` effort (Claude Opus 5.5, Claude Fable 5.1, and Claude Fable 5.2) with two subagent models at their default effort. With Claude Sonnet 5.5 subagents, all three landed between mean F1 0.825 and 0.833, for $139 to $172 USD per run. With Claude Haiku 5.5 subagents, they scored 0.677 to 0.716, for $47 to $88 USD. F1 balances precision and recall on the 130 planted defects. The gap between those two groups is far wider than the spread among orchestrators within either one. Claude Fable 5.2's runs predate its release.